**`claude_tag_category`**

`claude_tag_category` classifies spend from Claude Tag (Claude in Slack) in the legacy Claude Enterprise report `GET /v1/organizations/analytics/user_cost_report`. Its values are `engaged` (a person addressed Claude in a channel or thread), `proactive` (Claude responded without being addressed), `scheduled` (a scheduled routine ran), `monitoring` (Claude watching a channel it was asked to monitor) and `dm` (direct messages with Claude). The field is populated only when requested in `group_by[]`, is null for usage that is not Claude Tag, and may gain new categories over time.

```bash
curl -G https://api.anthropic.com/v1/organizations/analytics/user_cost_report \
    -H 'anthropic-version: 2026-10-21' \
    -H "Authorization: Bearer $ANTHROPIC_API_KEY" \
    -d 'starting_at=2026-09-01T00:00:00Z' \
    -d 'group_by[]=claude_tag_category'
```